**Archive Session on Google Cloud (Anthropic managed)**

For Google Cloud (Anthropic managed), the Managed Agents Archive Session endpoint (beta) is reached through `claude.googleapis.com`. The URL names the project, the location `global` and the workspace, followed by `/invoke/v1/sessions/$SESSION_ID/archive`. The example POST sends `Content-Length: 0` and takes its bearer token from `gcloud auth application-default print-access-token`.

```bash
curl https://claude.googleapis.com/v1/projects/$ANTHROPIC_GOOGLE_CLOUD_PROJECT/locations/global/workspaces/$ANTHROPIC_GOOGLE_CLOUD_WORKSPACE_ID/invoke/v1/sessions/$SESSION_ID/archive \
    -X POST \
    -H 'Content-Length: 0' \
    -H 'anthropic-version: 2026-10-21' \
    -H 'anthropic-beta: managed-agents-2026-04-01' \
    -H "Authorization: Bearer $(gcloud auth application-default print-access-token)"
```